Each session that a schedule launches needs something to begin working on. Claude Managed Agents (beta) therefore requires every scheduled deployment to carry one or more starting events of type `user.define_outcome` or `user.message`. Authors of a deployment file for `ant apply` supply the message by writing it beneath the frontmatter. Callers of the Python SDK's `client.beta.deployments.create` pass the events in the `initial_events` list.